**Why per-group cost rows can overlap**

Adding up the per-group rows of a Claude apps gateway cost report can count the same spend more than once. Someone who is a member of two groups is included in both groups' rows. For a breakdown with one row for each developer, group by `actor` instead of `rbac_group_id`. Either value goes in the `group_by[]` parameter of `GET /v1/organizations/analytics/cost`, an admin endpoint that needs gateway v2.1.317 or later.